Why is the new deployment bot already a member of the default workspace when nobody added it? Omar, a startup's only infrastructure engineer, asks this, and he also wants the bot to have developer-level access there.

On Claude Platform, every service account is already an implicit `workspace_user` member of the default workspace, so the membership exists without anyone requesting it. To give the bot a role of his choosing, Omar adds it explicitly with the Claude API's beta endpoint `POST /v1/organizations/workspaces/{workspace_id}/service_accounts`, using the default workspace's ID in the path and this body:

```json
{
  "service_account_id": "svac_01SDCCSbTxrXDpWc1phhtcfK",
  "workspace_role": "workspace_developer"
}
```

The explicit addition assigns the chosen role. The call requires an OAuth access token with the `org:admin` scope, from `ant auth login --scope org:admin` or a workload identity federation rule; Admin API keys are not accepted.